A game developer leaves several agent jobs running in the background overnight. She dislikes waiting for a session to restart from scratch when she opens it after an update, and she wants newly dispatched jobs to begin in the project folder she was standing in.

Two changes in Claude Code 2.1.163 apply. First, background agent sessions update to a new Claude Code version in the background, so opening a session after an update no longer waits on a cold restart. Second, dispatching from the state-grouped view of `claude agents` starts the session in the directory the agent view was opened from. If she runs `claude agents` inside her game's repository and dispatches a job from the state-grouped view, that session starts in that same directory.